Lucía set up her hotel group's Claude Enterprise organization during a pilot and became its Primary Owner. The head of IT should hold that role now. Her plan is to create a directory group containing only him and let automatic role assignment handle the handover.

That plan won't work. SCIM group mappings assign roles in Claude based on group membership in the Identity Provider, as part of SCIM directory sync (available on Enterprise plans, not Team plans), but they cannot assign the Primary Owner role. The role can only be transferred manually, from Organization settings > Members. The intended Primary Owner should be set before SCIM is enabled, so the transfer to the head of IT comes first and SCIM follows. If Lucía stays on as an Owner or Admin, she must be in a group mapped to a role, or enabling SCIM group mappings will remove her.